To hold a Claude Managed Agents session to $25.00 of spend at list prices, a Python developer expresses the cap as 2500 cents and supplies it when creating the session through the SDK's beta namespace:

```python
session = client.beta.sessions.create(
    agent=AGENT_ID,
    environment_id=ENVIRONMENT_ID,
    budget={"type": "limit", "max_list_cost": {"amount": "2500", "currency": "USD"}},
)
```

`AGENT_ID` and `ENVIRONMENT_ID` identify an existing agent and environment. The parameter that carries the cap is `budget`, and `"limit"` is the only value its `type` field ever takes.